When a Claude Code plugin is expected to grow, its author is advised to pick a layout that scales, to rearrange files early instead of waiting until reorganizing becomes painful, and to write an explanation of the plugin's organization in the README. Anthropic's plugin-dev plugin lists this advice as the scalability best practices in `component-patterns.md`, one of the reference files of its plugin-structure skill in the GitHub repository anthropics/claude-plugins-official.